# Forum Answer: "Tamil Isn't in Claude's Benchmark Table. Can I Still Use It?"

**Question.** I'm building a library catalog assistant for Tamil readers. Anthropic's multilingual scores for Claude don't list Tamil, and some of my users type it in Latin letters. We may run on Amazon Bedrock. Is this a dead end?

**Answer.** The table you found reports Global-MMLU, a multilingual knowledge benchmark, and it has 15 rows: English and 14 further languages. It isn't a list of supported languages. Claude is capable in many languages that were not benchmarked there.

The broader rule is that Claude accepts input and produces output in most world languages written with standard Unicode characters. Quality does vary. Widely spoken languages are particularly strong, and languages with fewer digital resources still get meaningful capability. With no published row to lean on, run your own tests in Tamil on real catalog questions, using the model you plan to ship.

On the Latin-letter typing: transliteration means spelling a language in another writing system, and it is best avoided. Results are optimal when the text reaches Claude in its native script, so submit Tamil in Tamil script wherever you can.

Platform choice is no obstacle. Multilingual support is a stable capability, not a beta, on Amazon Bedrock and Amazon Bedrock (bedrock-runtime). The same status applies on the Claude API, Claude Platform on AWS, Microsoft Foundry, and Claude Models on Google Cloud, whether Anthropic-managed or Google-managed. For the model, current options include `claude-fable-5-2`, `claude-mythos-5-2`, `claude-opus-5-6`, `claude-sonnet-5-6` and `claude-haiku-5-5`, and earlier releases such as `claude-sonnet-4-6`, `claude-opus-4-5-20251101` and `claude-haiku-4-5-20251001` are supported as well.